**Questions and answers on two encoder.py findings in the toml migration**

*What is examples/run1-toml/audit-notes.md?*
It is a preserved run artifact in Anthropic's GitHub repository anthropics/code-migration-kit-with-claude-code. It dates from the kit's first dogfood run, the migration of the Python library toml 0.10.2 to TypeScript, and it holds the results of "skeptic round 1", an audit of that migration's inventory rows. Like the other files in examples/run1-toml, it is a record and not a runnable demo.

*Did Python and JavaScript fail in the same way at the encoder.py:197 row?*
No. The inventory row said that the code "misbehaves identically", and skeptic round 1 found that claim false. On the Python side a `TypeError` is raised at line 188. On the JavaScript side a `for...in` loop silently does nothing.

*What did the audit require as a result?*
It required the translation to flag the divergence with a `TODO(port)` marker.

*What did the audit say about the variable `t` in the encoder.py:260 row?*
It said that `t` must be declared with this type:

```ts
Array<string|number|(string|number)[]>
```

That is an array whose elements are strings, numbers, or arrays of strings and numbers.

*Why was the declaration necessary?*
According to the audit notes, the dead branch otherwise narrows to `never` under strict `tsc`, that is, when the TypeScript compiler runs in strict mode. `never` is the type that TypeScript uses when no value is possible.